A security analyst at a freight company has to review a proposal for software that would help run outages, and she wants a worked example of judging what such a helper reads and does. One appears in "Zero risk isn't the job: a CISO's guide to agentic AI," where Anthropic Deputy CISO Jason Clinton runs Anthropic's incident response agent through four risk questions covering untrusted content, actions, blast radius and observability.

On the first, the agent ingested no untrusted content. Its inputs were Anthropic's own logs and internal Slack, both inside the trust boundary, so a prompt injection (attacker instructions hidden in content the agent reads) would require an insider or a compromised account rather than an anonymous attacker. On the second, it could read everywhere, but writes were limited to new documents and Slack messages: no edits or deletes, no permission changes, no external endpoints.